**Auditing an inherited Claude API service. How can I spot history edits that break preserved thinking when there's no helpful error?**

Compare request bodies. A thinking block fails the prefix check when content before it changes, and two comparisons expose such changes.

When a proxy or library that isn't yours sits between your code and the API, compare what it sends with what you handed it. Point its maintainer to Anthropic's guidance on libraries, proxies, and gateways.

When you have only a suspicion, and Claude Code isn't involved, capture all the request bodies of one conversation. Choose one that includes a compaction or a tool change. Then compare each body with the previous one, leaving out the new turns that it adds, and investigate whatever still differs.